A product manager at a coaching company is scoping a desktop Mac client. His list of open questions is short: can the meeting look like the company's own product, how do users sign in, and can coaches open a session while clients simply enter it? He wants to know if one reference handles all of this.

The `zoom-meeting-sdk-macos` skill in the partner-built Zoom plugin (repository anthropics/knowledge-work-plugins) covers each point. Its description reads:

```yaml
description: |
  Zoom Meeting SDK for macOS native apps. Use when embedding Zoom meetings in macOS with
  default/custom UI, PKCE + SDK auth, host start/join flows, and desktop meeting feature controllers.
```

Appearance falls under default or custom UI. Sign-in falls under PKCE plus SDK authentication. Coaches opening sessions and clients entering them fall under the host start and join flows. The skill also addresses desktop meeting feature controllers.